While upgrading a C# build-report bot, a developer removes single-value enums from the code that configures a Claude agent's tools and environment packages. Two enum names fail to resolve and look like more of the same, but they weren't removed.

Version 13 of the Claude API C# SDK (API version `2026-10-21`) turns only required one-value properties into constants. An optional property, such as the beta `BetaManagedAgentsGlobToolConfigParams.Type`, keeps its enum. Two of those surviving enums have a new name:

| v12 | v13 |
| --- | --- |
| `BetaManagedAgentsBashToolConfigParamsType` | `Anthropic.Models.Beta.Agents.Type` |
| `BetaPackagesType` | `Anthropic.Models.Beta.Environments.Type` |

Wherever the bot refers to either v12 name, the developer substitutes the v13 one. Both new enums are called `Type`, and the namespace tells them apart.